`ANTHROPIC_API_KEY` can interfere with managing OpenTelemetry destinations on the Claude API. When it is set, the SDK and the CLI send that key in place of your sign-in or token. For this reason, leave `ANTHROPIC_API_KEY` unset if a request to add, change, or delete a destination fails. A destination is the configured OTLP endpoint to which the API exports spans.